**Where to start when documenting a new workshop agent**

Someone who adds an agent to the anthropics/agent-sdk-workshop repository does not have to design its write-up from a blank page. A ready-made outline opens with the name of the agent as the heading and then allows one sentence to state the agent's job and its intended user. That outline is the README template stored at `extend/_template/README.md`, where the heading appears as the placeholder `[Agent Name]` until it is filled in.